**Buying a seat while adding someone to a Claude Team plan**

A new colleague can be added to a Claude Team plan even when all seats of the wanted type are taken, because a prompt to buy a seat comes up at that point, and an Owner or Primary Owner can make the purchase. There is one limit: a type the plan owns none of, such as Premium on a plan with only Standard seats, is not offered in the seat type selector.